A Claude API budget that assumes a jump to $3 input and $15 output per million tokens on September 1, 2026 overstates the cost of Claude Sonnet 5. That previously scheduled increase will not take place. The launch rate of $2 for a million input tokens and $10 for a million output tokens, first described as introductory through August 31, 2026, has become the standard price of Claude Sonnet 5.